To read a Conquest plan's goals in Claude there is `get_plan_goals`, and for its portfolios and projected values there are `get_plan_portfolios` and `get_plan_projected_values`. Insights, KPIs and strategies are matched by `get_plan_insights`, `get_plan_kpis` and `get_plan_strategies`, while `get_plan_data` is named for the plan's data. All seven retrieval tools belong to the Conquest MCP Server, which is listed in the Claude marketplace.